**Two `UsageTracker` classes compared: JavaScript and Windows/C++**

The "Minutes Calculation for Billing" guide in the partner-built Zoom plugin (repository anthropics/knowledge-work-plugins) shows the same client-side idea twice: note when each Zoom Video SDK participant joins and leaves, then add the durations into participant-minutes. The two sample classes, both named `UsageTracker`, differ in structure.

| Aspect | React Native/JavaScript | Windows/C++ |
|---|---|---|
| Class | Standalone class | Inherits from `IZoomVideoSDKDelegate` and overrides `onSessionJoin()`, `onUserJoin` and `onUserLeave` |
| Join and leave arguments | One `user` object | `IZoomVideoSDKUserHelper*` and `IVideoSDKVector<IZoomVideoSDKUser*>*` |
| Storage | `Map` keyed by `user.id` | `std::map` from user ID to a `ParticipantUsage` struct |
| Clock | `new Date()` | `std::chrono::system_clock` |
| Still present | `leaveTime` is null | `hasLeft` is false |
| Totals method | `calculateUsage()` | `calculateTotalMinutes()` |

In JavaScript, `onSessionJoin()` saves `sessionStart`, `onUserJoin(user)` stores the name with `joinTime` set to now, and `onUserLeave(user)` stamps `leaveTime`. The C++ callbacks receive a list of users, so they loop with `GetCount()` and `GetItem(i)` and read each user through `getUserName()` and `getUserID()`. The struct holds the name, `joinTime`, `leaveTime` and the `hasLeft` flag.

Both classes substitute the current time for anyone who has not left. The arithmetic differs:

```javascript
const endTime = participant.leaveTime || now;
const duration = (endTime - participant.joinTime) / 1000 / 60;
```

```cpp
auto endTime = participant.hasLeft ? participant.leaveTime : now;
auto duration = std::chrono::duration_cast<std::chrono::minutes>(
    endTime - participant.joinTime
);
totalMinutes += duration.count();
```

The C++ method casts each duration to `std::chrono::minutes` before summing and returns one total. The JavaScript method rounds its `totalParticipantMinutes` to two decimals and returns it alongside `sessionDuration` and `participantCount`.